Debugging an agent's traces and logs, evaluating it, making it observable, giving it memory and working with Cedar policies are five tasks covered by a single plugin in the Claude plugin marketplace. Each is offered as part of a skill set aimed at AI agents that are built, deployed and operated on AWS. All five are listed for the AWS Agents plugin, which also has skills for scaffolding agents with Amazon Bedrock AgentCore.